**Q: New to tool use here. Wolfram Alpha shows flags and maps on its site. When Claude calls it as a tool, do the pictures themselves come along?**

In the example output of the April 3, 2024 Claude Cookbook recipe "Using the Wolfram Alpha LLM API as a tool with Claude", they did not. The recipe uses the Anthropic Python SDK, and the tool result (the output your code sends back to Claude) was text. Visual items appeared in it as lines starting with `image:` followed by a URL. For the question about the five most populous countries, the Flags, Locations and Wikipedia page hits history sections each had such a line, for example:

```
Locations:
image: https://www6b3.wolframalpha.com/Calculate/MSP/MSP2445241bhh00e1he97fd00002684a23aaahea47d?MSPStoreType=image/png&s=14
```

No image data was embedded in the string, so what the recipe passed to Claude was the address of each picture.